In-house counsel at a biotech company needs the directors to approve an action this week, and they cannot find a time to meet. She wants a document they can sign in place of holding a meeting, and she has been using Claude to draft minutes.

That document is a written consent in lieu of a meeting. The board-minutes skill in Anthropic's corporate-legal plugin directs this drafting to a separate command:

```
/corporate-legal:written-consent
```

The written-consent skill handles three things: precedent search, state-law confirmation, and the scope warning for major one-off actions. Those are the functions that the board-minutes skill names when it points users there. She runs the command to draft the consent. If the action is a major one-off, the scope warning is the part of that skill that concerns her.